The `claude_desktop_deployment_configuration_updated` activity in Anthropic's Compliance API feed (`GET /v1/compliance/activities`) summarizes an administrator's creation or replacement of the organization's Claude Desktop deployment configuration. It records the resulting provider, status and version. It also lists three groups of changed settings: endpoint settings, with the host names they pointed at before and after; settings that run or read something on members' machines; and non-URL provider, project, account or client settings. The content of the configuration is not part of the activity.